General availability of the Files and Skills APIs reached Anthropic's Ruby SDK on 2026-08-19. A Ruby project that wants those two APIs in their GA form, or that needs the computer use toolset or the browser use toolset, depends on the release published that day with these changes. That release was Anthropic Ruby SDK 1.64.0.